Claude Tag, Anthropic's product that brings Claude into chat tools like Slack, is set up for a workspace at claude.ai/admin-settings/claude-tag. More information about it is available at a separate address, claude.com/docs/claude-tag. Anthropic listed both locations in its August 28, 2026 post "How Anthropic employees use Claude Tag," when the product was in public beta.